Contractors at Tomás's agency keep receiving the same settings as full-time staff, although the identity provider puts them in a separate group. Tomás, the IT administrator, suspects the group list arrives under a name he didn't expect, but his logs show nothing about what a sign-in token contains.

The Claude apps gateway, the server that handles developer sign-in and routes their Claude inference, has a verbosity control for this: the `CLAUDE_GATEWAY_LOG_LEVEL` environment variable. It accepts `debug`, `info` (the default), `warn` or `error`. At `debug`, the gateway also logs the claim names in each id_token, the identity token that the provider issues, so Tomás can compare them with his `groups_claim` value in `gateway.yaml`.

```bash
CLAUDE_GATEWAY_LOG_LEVEL=debug claude gateway --config gateway.yaml
```

The variable governs operational logs only. Audit events are always emitted, whichever level he chooses.